**`GIT_SSL_NO_VERIFY` on the Claude Code self-hosted runner**

`GIT_SSL_NO_VERIFY` isn't passed on to `checkout` and `post-session` hooks on the Claude Code self-hosted runner when Anthropic-managed git is in use. The 2.1.359 release notes of January 5, 2027 recorded this as a breaking change that had been in effect since 2.1.283. For the address of Anthropic-managed git, the notes said to set `GIT_SSL_CAINFO`.